`thread_fingerprint_mismatch` is an HTTP 400 error code for Threads in the Claude Messages API (`POST /v1/messages`). It means that a field that must stay the same across a Thread's turns differs from the value stored with the Thread, and the error message names each such field. Send the stored values, or change them by replaying the full conversation with:

```
thread: {"type": "create"}
```